Which skill was benchmarked, when, on which evals, and how many times per configuration? In skill-creator, a skill from the anthropics/claude-plugins-official repository, four fields answer these questions: `skill_name`, `timestamp`, `evals_run` and `runs_per_configuration`. The `evals_run` list may contain eval names or IDs. The example in the schemas reference adds `skill_path`, `executor_model` and `analyzer_model` alongside them. All of these sit in the `metadata` object of `benchmark.json`, the file that Benchmark mode produces.

```json
"timestamp": "2026-01-15T10:30:00Z",
"evals_run": [1, 2, 3],
"runs_per_configuration": 3
```